Scanned PDFs that require OCR call for pdf2image with pytesseract, while ordinary text extraction calls for pdfplumber. An Agent Skill on Claude Platform that states exactly this gives Claude a default library and one escape hatch for the special case. A Skill that instead strings together pypdf, pdfplumber, PyMuPDF and pdf2image as equal possibilities is confusing. Presenting several approaches when it is not necessary is the anti-pattern known as offering too many options.